**ngrok for local Zoom webhook development**

ngrok is the tool that the partner-built Zoom plugin's webhook server example uses to expose a locally running server at a public URL. The steps are to install it, start the server, and run ngrok against port 3000 in a second terminal:

```bash
npm install -g ngrok

node server.js

# In another terminal, expose to public URL
ngrok http 3000
```

The HTTPS URL that results, with `/webhook` appended, goes into the Zoom webhook configuration, for example `https://abc123.ngrok.io/webhook`.